A solo game developer wants a small coding helper for her level-editor scripts, set up from the terminal with as little configuration as possible. Claude Managed Agents (beta `managed-agents-2026-04-01`) lets her define one with a name, a model and the agent toolset. This minimal cURL request uses `claude-opus-5-6`, sets the `auto` permission policy (under which a tool call can pause for approval) and turns both web tools off:

```bash
curl -X POST https://api.anthropic.com/v1/agents \
  -H "Content-Type: application/json" \
  -H "x-api-key: $ANTHROPIC_API_KEY" \
  -H "anthropic-version: 2026-10-21" \
  -H "anthropic-beta: managed-agents-2026-04-01" \
  -d '{
    "name": "Coding Assistant",
    "model": "claude-opus-5-6",
    "tools": [
      {
        "type": "agent_toolset_20260401",
        "default_config": { "permission_policy": { "type": "auto" } },
        "configs": [
          { "name": "web_fetch", "enabled": false },
          { "name": "web_search", "enabled": false }
        ]
      }
    ]
  }'
```

The response contains the agent's `id`, such as `agent_abc123`. She saves it for starting sessions with `POST /v1/sessions`.